**`anthropic.types.beta` and `@anthropic-ai/sdk/resources/beta`**

`anthropic.types.beta` (Python) and `@anthropic-ai/sdk/resources/beta` (TypeScript) hold the input types for members of a custom browser driver. In the SDKs' beta browser toolset, a member is one browser action, and it receives the call context together with its input as a typed object.

```python
from anthropic.types.beta import BetaBrowserNavigateInput
```

```typescript
import type { BetaBrowserNavigateInput } from "@anthropic-ai/sdk/resources/beta";
```